**Q: I've always assumed the Anthropic Python client has to be handed the key in its constructor. Is `api_key=` required for Managed Agents code?**

It isn't required. The Anthropic Python SDK does accept an explicit key:

```python
import anthropic

client = anthropic.Anthropic(api_key="your-api-key")
```

That form is meant only for cases where you must inject one specific key into the client. Otherwise, call `anthropic.Anthropic()` with no arguments, and the client picks up credentials from `ANTHROPIC_API_KEY`, `ANTHROPIC_AUTH_TOKEN`, or an `ant auth login` profile. The no-argument form is the default and the preferred choice for local development, where a key should not be hardcoded. Treat `api_key=` as the exception.